Pause and archive are two operations that stop the cron schedule of a scheduled deployment in Claude Managed Agents (beta), and they differ in whether the stop can be undone.

```
POST /v1/deployments/{deployment_id}/pause
POST /v1/deployments/{deployment_id}/archive
```

The first, PauseDeployment, suppresses scheduled triggers and is reversible, so it suits a temporary stop. The second, ArchiveDeployment, is terminal: the schedule ends and the deployment becomes immutable.